Every Monday morning, an IT manager at an architecture practice opens the Claude Enterprise spend figures and finds them barely different from the week before. The rollout settled long ago, and she wonders whether the ritual is worth her time.

The recommended starting cadence for a Claude Enterprise spend review is monthly. Once the defaults are set, such as the default model and the effort caps, spend moves slowly. A monthly pass over the analytics dashboard, which shows spend by model, top consumers and where usage is climbing, is enough to catch a trend while there are still levers to pull. She can replace the Monday check with one calendar slot a month. The exception is any period when the picture is still forming, for example a new surface or group coming online or a budget with no headroom; then weekly or biweekly reviews fit better.